Lena, a student, has the coordinates of her campus and wants her assistant to report the next few days of weather. She expected a single web request to do it and is unsure which address to call.

The TypeScript weather tutorial for the Model Context Protocol (MCP) solves this in its `get_forecast` tool with two requests to the NWS API, the outside weather service. The first looks up the point, with each coordinate formatted to four decimals by `toFixed(4)`, and yields a forecast URL. The second fetches that URL.

```typescript
const pointsUrl = `${NWS_API_BASE}/points/${latitude.toFixed(4)},${longitude.toFixed(4)}`;
const pointsData = await makeNWSRequest<PointsResponse>(pointsUrl);
const forecastUrl = pointsData?.properties?.forecast;
if (!forecastUrl) {
  throw new Error("Unable to fetch forecast data for this location.");
}
const forecastData = await makeNWSRequest<ForecastResponse>(forecastUrl);
```

`NWS_API_BASE` is the API's base address and `makeNWSRequest` is the tutorial's request helper. From the periods returned, the tool keeps only the next 5, using `rawPeriods.slice(0, 5)`.